An invoice-processing service needs Claude's answers to match a fixed schema, and its tool definitions set `strict: true`. The organization encrypts its data with its own key. A developer plans to move the service to a Claude Fable model and wants to know whether the schema enforcement comes along.

It doesn't. In organizations that use customer-managed encryption keys (CMEK) on Claude Platform, structured outputs are turned off for Claude Fable and Claude Mythos models, and that includes `strict: true` on tools. With other models, the data that structured outputs store at rest is encrypted with the customer's key. If the invoice service depends on structured outputs or strict tools, the developer should keep it on a model outside the Claude Fable and Claude Mythos families while the organization uses CMEK.